.NET file-based-app syntax includes the shebang `#!/usr/bin/env dotnet` and directives such as `#:package Anthropic@*`. Neither line belongs in a `Program.cs` that is compiled through an existing `.csproj`. In that setting, code written for the Anthropic C# SDK fails to build with `CS1024: Preprocessor directive expected`. A Claude API program in a standard project should open with plain `using` statements, followed by top-level statements.

```csharp
// Leave these out when a .csproj builds the file:
// #!/usr/bin/env dotnet
// #:package Anthropic@*

using System;
using Anthropic;
using Anthropic.Models.Messages;
```